**Q: Our schedule export has machine hours but nothing on staffing. What is Claude supposed to do with a load check that can't see labour?**

It is supposed to tell the estimator about the gap. The quote-build skill in the Claude for Manufacturing plugin gives Claude the instruction "Name what was checked and what was not," and it uses this very situation as its example: a load check that looked at machine hours but could not see labour availability should say so. The skill explains that this disclosure is "the difference between a caveat the estimator can weigh and a promise they cannot." An estimator who knows labour was left out can take that into account before committing to the delivery date.